Deciding whether to trust an AI answer or supply your own sources depends on the kind of question asked. A mainstream topic or a popular language falls where large language models in general are strong, and rare, recent, niche or contested material falls where they are weaker. The reason is training data: what showed up frequently, recently and consistently is what a model knows. Claude Academy's course "AI capabilities and limitations" teaches this under the property named Knowledge.